**Q: I'm new to evals. In my retrieval test, "nothing found" is sometimes the correct answer. Should an empty response count as "nothing found"?**

No. Anthropic's eval-audit-and-sweep skill treats this as a specific, common mix-up in its audit checklist. A model asserting a negative, for example "no matching records found", is making a claim. A model that returns an empty response, crashes, has its stream truncated or produces unparseable output has failed to answer. The harness and grader must tell the two apart. If both receive the same label, a model that errors on every input can score the same as one that analysed each case and correctly found nothing. The checklist says to look for this especially in detection, classification and retrieval evals where "none" is a valid answer.